Luis walks warehouse aisles with a clipboard in one hand and wants to show Claude a label without unlocking his iPhone first. The "Analyze Photo with Claude" control in Claude for iOS sends images to Claude for analysis and can sit on the Lock Screen on iOS 18 and above.

1. Touch and hold the Lock Screen until the customization screen appears.
2. Tap "Customize".
3. Select the lock screen to modify.
4. Remove one of the controls at the bottom with the Remove button (minus sign), then tap the Add button (plus sign) to open the controls gallery.
5. Scroll or search for "Analyze Photo with Claude" and tap to select it.
6. Tap "Done".

Luis can then access the control without unlocking the device or opening the Claude app first.